**Finding your way through the probe-sdk skill: a decision guide**

This guide concerns the `probe-sdk` skill in the partner-built Zoom plugin, which lives in Anthropic's knowledge-work-plugins GitHub repository.

**Is Probe SDK the right subject for your task?** It is if you want to check, before a meeting or session workflow, whether media devices, network quality and browser capability are in order. The skill presents the Zoom Probe SDK as a web diagnostics SDK used for that validation ahead of meetings and sessions. If you only have a Zoom app idea and do not yet know which product fits, the plugin's `/start` slash workflow routes you to the right product and build path.

**Where should you begin reading?** The skill's overview sends readers to `SKILL.md` for full documentation and navigation.

**Which linked document matches your need?** The overview's quick links are these:

- For concepts, open Architecture and Lifecycle at `concepts/architecture-and-lifecycle.md`.
- For scenarios, open High-Level Scenarios at `scenarios/high-level-scenarios.md`.
- For examples, there are two pages: Diagnostic Page Pattern at `examples/diagnostic-page-pattern.md` and Comprehensive Network Pattern at `examples/comprehensive-network-pattern.md`.
- For reference material, use the Probe Reference Map at `references/probe-reference-map.md` or Sample Validation at `references/samples-validation.md`.
- For troubleshooting, open Common Issues at `troubleshooting/common-issues.md`.

A developer who wants to verify browser capability and media devices on a web page before users enter a Zoom session would therefore read `SKILL.md` first and then look at the Diagnostic Page Pattern example.